**Troubleshooting: the Claude Code sandbox after version 2.1.345**

These entries cover sandbox changes reported for Claude Code 2.1.345 (December 10, 2026).

*Auto mode stops on Bash commands that used to pass.* The release made auto mode check sandboxed Bash commands the same way as any other command. The setting `sandbox.autoAllowBashIfSandboxed` stopped approving them in auto mode, and an ask rule covering all of `Bash` began to ask for sandboxed commands too. If such a rule is in your permissions, the prompts are expected.

*Java tools have no network access.* The sandbox began looking for the package `@anthropic-ai/sandbox-runtime` on your PATH. When Java tools lose the network, reinstall that package with `--prefix ~/.npm-global`.

*Claude Code won't start, or commands are restricted for no visible reason.* Check the managed `sandbox` settings that your admin distributes. A breaking change in effect since 2.1.283, and listed in the 2.1.345 notes, meant that an invalid value there was no longer ignored. It could restrict commands or stop startup. Run the diagnostic command:

```
claude doctor
```

It lists most such values but not all of them, so read the managed settings by hand if its output is clean and the problem remains.

*Sandboxed commands in Claude Desktop can read saved logins.* Version 2.1.341 had stopped sandboxed commands from reading saved SSH, cloud and similar logins by default. In 2.1.345 one Desktop case was reversed: when `allowedWorkspaceFolders` was the only thing turning the sandbox on, sandboxed commands in the Code tab could again read saved SSH and cloud logins.